Interactive viewers are the part of Claude Science that displays scientific results next to a Claude chat. They cover single-cell maps, gene expression, proteins, molecules, genome tracks and animations, and a user can ask Claude about what appears in them. Opening one takes three steps: add Claude Science to Claude, open a chat on a computer, and select a result in Claude's answer. On a phone or tablet, the result shows only as a picture or as text.